**A manager wants proof before closing the ticket**

At a construction-estimating software company, the engineering manager won't close the task "connect our Azure subscription to Anthropic" on a developer's word that the clicks seemed to work. She asks for something specific to look at.

Anthropic's Verification Portal provides it. After the developer clicks **Verify**, follows any further prompts, and clicks **Done**, the portal opens the page for that cloud account. The status on that page should be **Linked**, and that word is what the developer can show her. The check is the same for an AWS account or a Google Cloud project.

If the page shows a different status, or an error appears, the ticket stays open. The [Linked cloud accounts troubleshooting](https://platform.claude.com/docs/en/manage-claude/linked-cloud-accounts/troubleshooting) guide matches what appears in the portal to its fix.